At the end of each season, a youth soccer league's admin app has to produce a standings spreadsheet, a slide deck for the parents' meeting, a letter to sponsors and a printable schedule. The volunteer developer dreads learning four file-generation libraries.

Agent Skills, which are folders of instructions, scripts and resources that Claude loads dynamically, launched in beta on October 16, 2025 (`skills-2025-10-02`) with a set of prebuilt Skills managed by Anthropic. They covered four file types, each matching one of the league's outputs:

- Excel (.xlsx) for the standings
- PowerPoint (.pptx) for the meeting deck
- Word (.docx) for the sponsor letter
- PDF for the schedule

Since Anthropic managed these Skills, the volunteer had nothing to write or upload for those formats. They did require the code execution tool to be enabled, so the app's requests had to turn it on.